During a week of tuning prompts for a recipe-scaling agent, a meal-kit developer launched a few hundred trial runs. She assumed each one disappeared once the agent finished converting grams and cups, so her test script has no clean-up step.

That assumption does not hold for Claude Managed Agents (beta). Each run takes place in a session, where Claude uses its tools, and a session is a stateful resource. Its transcript persists until the developer deletes it, so finishing a task does not remove the record. If she wants the trial transcripts gone, deleting them is her job, and her test script needs a step that does it. Sessions are served by the `/v1/sessions` endpoint. In line with this, Managed Agents is not eligible for zero data retention (ZDR), apart from self-hosted Managed Agents under Legacy ZDR.